# Decision guide: which version of a Claude Code mod is running after a failed change?

When a change to a Claude Code mod fails to load, the last working version may still be running, or nothing may be. The exact line decides your next step.

**`reload failed, the previous version stays loaded: <reason>`**
The last working version keeps running, but only for now. If the change still fails the next time Claude Code reloads all plugins, for example when you run `/reload-plugins`, that version unloads too. Fix the error before triggering a full reload if you want to keep the mod available.

**`reload failed: <reason>`**
This shorter form doesn't say what is loaded. Run `/plugin` at the Claude Code prompt and read the `mods active` line, widening the terminal if names are cut off. A mod named there still has its last working version loaded. When the name is absent, or no such line appears, no version is loaded.

**`This mod's change didn't load, so the earlier version is still running: <reason>.`**
This transcript line begins with the mod's name and concerns a mod that Claude wrote in the current session. The earlier version is still in place.

**`This mod didn't load, and the earlier version is no longer running: <reason>.`**
The setting is the same, a mod Claude wrote in this session, but here the earlier version is gone.

For those last two lines, Claude doesn't see the message. Copy it from the transcript and paste it into your next message when you ask Claude for a fix.

After either `reload failed` line, correct what the reason names and save the change. A `reloaded` line confirms that the mod loaded.